Brand-name brainstorming is the whole product of a small naming agency, and its slider from "safe" to "wild" maps straight to a randomness value. Before committing to a model for the year, the agency needs to know which ones honour that slider.

The value is `temperature`, one of three sampling parameters along with `top_p` and `top_k`. Under Claude API version `2023-06-01`, the Claude 4.6 / 4.5 line accepts them: Opus 4.6, Sonnet 4.6, Haiku 4.5 and Opus 4.5, the last only until it retires on 2027-01-22. On Amazon Bedrock and Google Cloud Vertex AI, older models that each platform still serves accept them too, on retirement schedules those platforms set themselves.

With the `anthropic` Python SDK 1.x the value goes through `extra_body`:

```python
client.messages.create(..., model="claude-sonnet-4-6", extra_body={"temperature": slider_value})
```

Under API version `2026-10-21`, every model rejects all three parameters.